# Ticket history: replacing an EFS end customer's user profile on Amazon Bedrock

**Context.** The platform serves Claude through Amazon Bedrock with Enterprise Frontier Safeguards (EFS), which keeps retained data in customer-controlled storage. Example Co has a Bedrock project linked to a user profile, and it needs a different profile.

**Update 1, triage.** Had Example Co been joining EFS with a profile that it keeps, we would just mark that profile as eligible. A replacement is heavier. A linked project can't move to another profile, so we repeat onboarding with a new profile and a new project. Confirmed no other change in the past 30 days, since a profile shouldn't change more than once in any 30-day period.

**Update 2, profile settings.** Example Co buys API access from us, so the access type is `passthrough`. It doesn't serve Claude to customers of its own. If it did, it would need two user profiles, as only internal use gets EFS.

**Update 3, AWS.** With the new project linked, we saved the bucket and key on it with `aws bedrock put-project-data-retention-storage`, then enrolled it:

```bash
aws bedrock put-trusted-access-program-project-enrollment \
  --program-identifier anthropic-efs \
  --project-identifier "$PROJECT_ID" \
  --opt-in enabled \
  --region us-east-1
```

**Update 4, first request.** Sent from Python with the latest Anthropic SDK and its Bedrock package:

```python
from anthropic import AnthropicBedrock

client = AnthropicBedrock(aws_region="us-east-1")

message = client.messages.create(
    model="us.anthropic.claude-fable-5-2",
    max_tokens=128,
    messages=[{"role": "user", "content": "Hello"}],
    user_profile_id="uprof_011CZkZCu8hGbp5mYRQgUmz9",
    extra_headers={"X-Amzn-Bedrock-ProjectIdentifier": "proj_abc123def456"},
)
```

The header is there because this `bedrock-runtime` client calls `InvokeModel`, which (streaming included) takes the project in `X-Amzn-Bedrock-ProjectIdentifier` and `user_profile_id` in the body. The SDK's workspace ID argument would not have named the project.